A daily per-model breakdown of Claude token consumption arrives sorted by size, with the highest `total_tokens` at the top, and it omits any day on which a model had no usage. In Python, grouping by model and using one-day buckets yields this report:

```python
client = anthropic.Anthropic()

rows = client.beta.organization.analytics.usage.list(
    starting_at="2026-09-01T00:00:00Z",
    ending_at="2026-09-08T00:00:00Z",
    time_bucket_width="1d",
    group_by=["model"],
    limit=10,
)

for row in rows:
    print(f"{row.starting_at} {row.group.model}: {row.usage.total_tokens}")
```

Each printed line shows the bucket start, the model and its token total. The method is the Anthropic SDK's entry to the Usage and Cost Analytics API (beta).